Checking whether a release is ready can involve reviewing code and executing UAT, meaning user acceptance testing. Those two release tasks sit alongside incident investigation, vulnerability scanning of code and penetration testing in the stated purpose of one Claude marketplace plugin built on AWS Ops Agent and AWS Security Agent: AWS Agents for DevSecOps.